**Being asked to switch models after a flagged message**

A flagged message can lead Claude Code to ask whether it should change to another model. Release 2.1.359, dated January 5, 2027, brought in this question on third-party providers and with telemetry off, and it is asked once. A user who would rather not see the question can avoid it by setting `switchModelsOnFlag`.